`summarize-conversation` is a skill in the Conversations & SMS for GoHighLevel plugin from MakeBox. It summarizes a whole GoHighLevel conversation with a customer, spanning SMS, email, chat and calls. The summary addresses three points: what the customer wants, what was promised, and what is still open. It is meant for moments when someone asks to catch up on a message thread.